A small team runs a meal-planning web app, and a survey shows that most of its users already use Claude. Many visitors still abandon the registration form when asked to invent another password. The team also wonders whether its catering-business customers could cover their own Claude usage.

Claude Platform OAuth addresses both wishes. It lets people use their Claude account to approve what a developer's product asks for. It suits products whose users already use Claude and who should be able to sign up without a new password, or to pay for usage through their own organization. The meal-planning team would look at Signing in with Claude for registration and at Linked billing for payment. Claude Platform OAuth is a Beta Service, so its endpoints, parameters, and behavior can change during the beta.